The Rate limits page in the Claude Console, at platform.claude.com/spending/rate-limits, displays an organization's current Claude API limits. The Rate Limits API is the option for working in code: it reads the organization's limits and sets workspace limits. Workspace limits are user-configurable limits for the workspaces inside an organization.